**Briefing: the container image and stated benefits of the Zoom S2S OAuth with Redis example**

**Subject.** "S2S OAuth with Redis Caching (Production Pattern)" is an example in the oauth skill of the partner-built Zoom plugin, which lives in the anthropics/knowledge-work-plugins repository. It is an Express app that authenticates to Zoom with Server-to-Server (S2S) OAuth and keeps the resulting access token in Redis.

**The image.** The example packages the app with a six-instruction Dockerfile:

```dockerfile
FROM node:18
WORKDIR /app
COPY package*.json ./
RUN npm install
COPY . .
CMD ["node", "index.js"]
```

The base image is `node:18` and the working directory is `/app`. The `package*.json` files are copied first, `npm install` runs next, and the rest of the source follows. The container starts by running `node index.js`.

**One shared token.** Among the benefits that the example lists is a single token for all requests, which gives account-wide access.

**An early expiry in the cache.** Zoom's token response includes `expires_in`, and the app caches the token for `expires_in - 10` seconds. According to the example, that 10-second buffer prevents race conditions.

**Behavior on exit.** Graceful shutdown is another listed benefit: the app clears the cached token when it exits. In `index.js`, a `cleanup` function deletes the `access_token` key from Redis, and two lines register it:

```javascript
process.on('SIGTERM', cleanup);
process.on('SIGINT', cleanup);
```